In a Kubernetes pod where application code fetches its own JWT-SVID (the short-lived identity token from Idira Secure Workload Access, or SWA), the application container is the one that must reach the SWA Agent. This is the token provider setup for Workload Identity Federation to the Claude API. Access deserves tight control, as any process that obtains the workload's token can make Claude API calls as that workload. To expose the agent's socket, mount the host directory `/tmp/swa-agent/public` into the application container at the same path, using a `hostPath` volume.